**Troubleshooting: a workspace automation job authenticates as the wrong identity**

*Situation.* A scheduled job calls the Claude Platform Admin API to manage workspaces or their members through the Anthropic SDK or the `ant` CLI. It works on one machine and not on another, although the code is identical. Check the credential in this order.

**Is an application key in the environment?** A build machine often has `ANTHROPIC_API_KEY` set to the key that the application uses for ordinary Claude API traffic. If that key is scoped to one workspace, which includes workspace keys, the Admin API workspace endpoints will not work with it. Three kinds of credential are accepted:

- a Console Admin API key
- an access token with the `org:admin` scope
- a personal or service account key scoped to the organization

**Is the token being shadowed?** An `org:admin` token belongs in `ANTHROPIC_AUTH_TOKEN`. Exporting it is not enough when `ANTHROPIC_API_KEY` is also present, because the API key is the one that the SDK and the `ant` CLI then send. Clear it before the job starts:

```bash
unset ANTHROPIC_API_KEY
export ANTHROPIC_AUTH_TOKEN="<org:admin access token>"
```

**Does the key's owner have the permission?** Organization scope alone does not grant administrative rights. A personal key acts with its user's permissions, and a service account key with those of its service account.

**Does the organization run on a cloud platform?** For Claude Platform on AWS and for Claude Models on Google Cloud (Anthropic managed), the three credentials above are not the way in. Workspace management there goes to the platform's base URL and is authenticated with that platform's credentials.